Skills are a feature of Claude Managed Agents, which is in beta, for attaching expertise to an agent. That expertise is filesystem-based and reusable, and its purpose is to support domain-specific workflows. Skills address a different need than permission policies do: a permission policy controls which tool calls can run, whereas a skill supplies the agent with expertise for work in a particular domain.